**How can I tell which limit our customer hit when the Claude API returns `402 linked_organization_spend_limit_reached`?**

The response doesn't identify it. In linked billing (beta), where your OAuth app's requests are charged to the customer's Claude organization, someone there with the Admin or Billing role has to look at three places in the Claude Console:

- **Linked platforms:** Your app's page holds their spend cap for your app, which they can set or raise. A cap set on that page replaces the default cap that they set for all linked platforms.
- **Spend limits:** They can raise their organization's monthly spend limit here.
- **Billing page:** This is where they check the credit balance and buy credits.